# Worked example: mixing typing and speech in one Claude Code prompt

A developer signed in with a Claude.ai account has run `/voice` in the Claude Code CLI. Dictation offers hold mode (hold a key while speaking) and tap mode (tap to start, tap again to send). She uses hold mode. Because speech is transcribed live into the prompt input, she can alternate between keyboard and voice.

She types the opening and then holds `Space`:

```
> refactor the auth middleware to ▮
  # hold space, speak "use the new token validation helper"
> refactor the auth middleware to use the new token validation helper▮
```

While she talks, the words are dimmed, and the cursor is a bar that rises and falls with her microphone level. Turning on `prefersReducedMotion` would disable that bar. On release, the text is finalized and the cursor sits at its end.

She holds `Space` again and adds "and return JSON errors for OAuth failures." The terms `JSON` and `OAuth` are transcribed correctly, as `regex` and `localhost` would be, since both modes are tuned for coding vocabulary. Her project name and git branch name are also passed along automatically as recognition hints.

Next she moves the cursor to the start of the line and dictates a sentence of context there, because transcripts go wherever the cursor is.

Nothing has been sent so far, since hold mode waits for `Enter` by default. Had she set `"autoSubmit": true` in the `voice` settings object, her first release would have submitted the prompt, because that transcript met the three-word minimum.